**Two engineers discuss restricting Claude's bash tool**

Priya and Tom were deciding how their application should filter the commands Claude requests through the bash tool (`bash_20250124`) before running them.

**Tom:** I'd write down the dangerous commands and refuse those.

**Priya:** That's a blocklist, and it admits anything we forgot to think of. An allowlist names what may run and refuses the rest. Anthropic's Python example starts from these two sets:

```python
ALLOWED_COMMANDS = {"ls", "cat", "echo", "pwd", "grep", "find", "wc", "head", "tail"}
SHELL_OPERATORS = {"&&", "||", "|", ";", "&", ">", "<", ">>"}
```

It splits the command with `shlex.split` and requires the first token to be one of those nine programs.

**Tom:** And the second set stops chaining?

**Priya:** Only when the operator stands alone as a word. Every token after the first is refused if it equals one of those operators or starts with `$` or a backtick. Remove the spaces and the operator slips by. In `cat data.txt|grep x`, the tokenizer returns `data.txt|grep` as one token, which matches nothing in the set.

**Tom:** So it misses glued pipes. Does it also block things we want?

**Priya:** It does. Spaced `&&`, pipes and redirection are all rejected, and Anthropic's other bash tool examples use them. `cd /tmp && pwd` wouldn't pass. We have to decide for ourselves which commands and operators our application permits.

**Tom:** If it leaks, what protects us?

**Priya:** Isolation. The validator is a tripwire for obvious mistakes, and it isn't an enforcement boundary. The real control is running the entire bash session inside a container or a virtual machine, and we need that however carefully we write the allowlist.